**Readable labels for a Claude API error dashboard**

*Our dashboard groups Claude API failures by status code, and teammates keep asking what 529 means. I was about to maintain my own number-to-label table. Do the SDKs already give me a label?*

They do. All `APIStatusError` subclasses in the Claude API SDKs (in Python, the exceptions for non-2xx HTTP responses) expose a `.type` property that returns the API error type string. Values include `"invalid_request_error"`, `"authentication_error"`, `"rate_limit_error"` and `"overloaded_error"`, and that last one is your 529. Group the dashboard on this string and you are classifying errors by type name instead of by status code. The spelling `.type` applies to Python, TypeScript, Ruby and PHP; Java reads it with `.errorType()` and Go with `.Type()`.